**`cache_is_stale()` in a Bash Claude Code status line script**

`cache_is_stale()` is a function defined in the Bash version of Claude Code's git-caching status line example. It returns true in two cases: the file at `$CACHE_FILE` does not exist, or the current time from `date +%s` minus the file's modification time is greater than `$CACHE_MAX_AGE`, which is 5 seconds. The Linux `stat -c %Y` form must precede the macOS `stat -f %m` form.

```bash
cache_is_stale() {
    [ ! -f "$CACHE_FILE" ] || \
    [ $(($(date +%s) - $(stat -c %Y "$CACHE_FILE" 2>/dev/null || stat -f %m "$CACHE_FILE" 2>/dev/null || echo 0))) -gt $CACHE_MAX_AGE ]
}
```